# Briefing: What `scripts.run_loop` Does

**Purpose.** `scripts.run_loop` is the script that the skill-creator skill, in Anthropic's claude-plugins-official repository, uses to improve a skill's description automatically. Its input is an eval set, a JSON file of sample prompts marked as ones that should or should not trigger the skill.

**Invocation.** Skill-creator tells Claude to run the script in the background:

```bash
python -m scripts.run_loop \
  --eval-set <path-to-trigger-eval.json> \
  --skill-path <path-to-skill> \
  --model <model-id-powering-this-session> \
  --max-iterations 5 \
  --verbose
```

**Model choice.** The value for `--model` is the ID of the model powering the current session, which Claude takes from its system prompt. The stated reason is that the triggering test should match what the user actually experiences.

**Method.** The script divides the eval set into 60% train and 40% held-out test. It evaluates the current description by running each query 3 times, which is meant to give a reliable trigger rate. Next it calls Claude to propose improvements based on what failed. Every new description is re-evaluated on both train and test, and the cycle iterates up to 5 times.

**Monitoring.** Claude is told to tail the output periodically during the run and keep the user informed of the current iteration and the scores.

**Output.** On finishing, the script opens an HTML report in the browser with the results per iteration. It also returns JSON containing `best_description`. That description is selected by test score rather than train score, to avoid overfitting.